An engineer at a furniture retailer has connected Claude to an internal inventory service and tells a colleague that the security work is finished, since the connection is encrypted. The colleague wants to know what comes built in and what is still the team's job.

For MCP tunnels on Claude Platform (in research preview), the architecture supplies three strong defaults: connectivity is outbound-only, encryption is end-to-end, and IP addresses are validated. Those defaults don't settle the matter, because the overall security of the tunnel stack, meaning the components the operator runs such as the proxy and cloudflared, also depends on how it is configured and operated.

The retailer therefore still owns choices such as requiring OAuth on each MCP server, narrowing `upstream.allowed_ips`, rotating the server certificate and tunnel token, updating images and watching logs.